A cloud engineer at a manufacturer has made a storage bucket in the company's own cloud account and wants the company's Claude organization to know about it. She also wants to know whether registering it means that it has been checked.

The Claude API calls such a registered bucket External Storage, and the endpoint she needs is Create External Storage:

```
POST /v1/organizations/external_storage
```

This call registers a bucket in the organization's own cloud account. The new External Storage is saved as `pending_configuration`, and verification happens when it is activated. A successful create call therefore leaves a second step. To have the bucket verified and made available, she later calls Activate External Storage:

```
POST /v1/organizations/external_storage/{external_storage_id}/activate
```